**Cluster or single machine?**

A Kubernetes cluster and a lone VM call for different installers when you deploy the stack for an MCP tunnel, the Claude Platform research preview that reaches private Model Context Protocol (MCP) servers. The cluster takes the Anthropic Helm chart. The single host, or a local test, takes Docker Compose. Even a team bound for Kubernetes should, on its first attempt, bring up a local tunnel with Docker Compose and a sample MCP server by following the quickstart.